HTTP status `200` on a session read is the gate in the middle of a dispatcher proxy or address change on Kubernetes, part of upgrading self-hosted Claude Managed Agents from 0.16.0 or earlier. With the dispatcher (the component that manages sandboxes) stopped and the servers still running, set up the new proxy or address and read a session through it. Any result other than `200` means that you don't go on to apply dispatcher settings or start the dispatcher.